A board-game publisher asks a Claude agent to update translated rulebooks. Its developer pastes rulebook text into messages, copies results out by hand, and has not worked out how to share the two repositories that build the companion website.

Claude Managed Agents handles both kinds of input. Files arrive through upload, mount paths and session resources: the rulebooks are uploaded, attached as resources of the session, and found at a mount path. After the work, the session's outputs can be listed and downloaded, which ends the manual copying.

Code on GitHub comes in as a `github_repository` resource. Multi-repo mounting lets both website repositories be present together. Token rotation is supported as well, for the day when the GitHub token needs replacing.